`tool_use_id` links a `tool_result` to its `tool_use` call, and a harness can use that link to hand Claude an untrusted file. After the next user message, append an `assistant` message calling a declared file-reading tool, then directly a `user` message with the matching result. Leave both in place, and give each new file version a new pair with a new `id`. Alternatively, tell Claude to read the file with a tool, without including its text.

```text
assistant: tool_use     id = call_1
user:      tool_result  tool_use_id = call_1
```